# When Enterprise Frontier Safeguards needs Anthropic's involvement

Most of the setup for Enterprise Frontier Safeguards (EFS, in beta on Claude Platform) happens in the Claude Console, but four situations call for a conversation with Anthropic.

| Situation | Contact | Timing |
| --- | --- | --- |
| Removing an organization's EFS access | Anthropic account team | When access should end |
| Removing the no-PHI record | Anthropic support | After weighing the effects |
| Running EFS in a new organization because of Legacy Zero Data Retention (ZDR) | Anthropic account team | Before accepting the terms |
| Turning on HIPAA readiness while using EFS on Claude Models on Google Cloud (Google managed) or Amazon Bedrock | Anthropic account team | Before turning it on |

**Access.** An organization has no self-service way to give it up. Getting access turns on the Compliance API for the organization, though it enables EFS in no workspace.

**The record.** Anthropic keeps it when a customer confirms that an organization doesn't process protected health information (PHI). Nobody but Anthropic support can remove it, and doing so can end EFS access and make the organization's API requests fail.

**Legacy ZDR.** A company with a Business Associate Agreement (BAA) and Legacy ZDR puts EFS in a new organization. When BAA coverage relies on Legacy ZDR, PHI workloads run in the Legacy ZDR workspace, in an organization without the record. Otherwise they run in a separate organization with HIPAA readiness turned on.

**HIPAA readiness.** It needs a BAA with Anthropic, and with that BAA, EFS is not currently available on those two platforms.